"We know some research sessions drop reasoning. Does it hurt answers or the bill?" asks a product manager for a literature-review assistant built on Claude Mythos 5.1. The engineers have a count of dropped blocks but nothing linking it to outcomes.

A join supplies the link. Under the Claude API's preserved thinking check, editing earlier conversation content invalidates later `thinking` blocks. In Arm 2 of the three-arm validation protocol, the unchanged harness runs with `drop_block` set in the eval runner's configuration, and `input_transformations` is recorded for each response. Those entries identify the conversations that lost reasoning. The engineers join the records to each conversation's eval score and token usage. The result shows whether the sessions that lost reasoning scored worse, whether they used more tokens, and by how much, which answers both halves of the manager's question.